**Q: My Zoom Video SDK app is a plain Windows console program with no window at all. What should the message-processing part look like?**

The Zoom plugin for Claude places the loop after `joinSession()` in its console example. An outer `while (running)` loop contains an inner `PeekMessage` loop that takes messages off the thread's queue. A `WM_QUIT` message ends the run, and every other message goes to `TranslateMessage` and `DispatchMessage`. After the inner loop, `Sleep(10)` provides a small pause to avoid 100% CPU use.

```cpp
bool running = true;
while (running) {
    MSG msg;
    while (PeekMessage(&msg, NULL, 0, 0, PM_REMOVE)) {
        if (msg.message == WM_QUIT) {
            running = false;
            break;
        }
        TranslateMessage(&msg);
        DispatchMessage(&msg);
    }
    Sleep(10);
}
```